**Copying `~/tunnel-logs.txt` to a safe system**

`~/tunnel-logs.txt`, and each additional log file saved while responding to a compromised Claude Enterprise MCP tunnel, can hold sensitive data. Copy every such file to a safe system. The copy isn't allowed to hold up the next step, which is stopping the tunnel stack once the tunnel is archived. Files that haven't been copied by then are copied directly after the stack is stopped.